**Q: How do I tell whether my command channel send worked in the Zoom Video SDK for Windows? Does it hand back a bool or something?**

`sendCommand` on the command channel returns a `ZoomVideoSDKErrors` value. The example in the Zoom plugin from Anthropic's knowledge-work-plugins repository treats `ZoomVideoSDKErrors_Success` as a successful send and has its wrapper method return true. For any other value it prints the error code and returns false. This is the logic in its `SendToAll` method:

```cpp
ZoomVideoSDKErrors err = m_cmdChannel->sendCommand(nullptr, command.c_str());
if (err == ZoomVideoSDKErrors_Success) {
    std::wcout << L"Sent to all: " << command << std::endl;
    return true;
}

std::cout << "Send failed: " << err << std::endl;
return false;
```

The same example describes the channel's delivery as best effort, not guaranteed.